Devon, a game developer, has an issue-tracker MCP server listed in `claude_desktop_config.json` on his laptop. He opens an SSH session in Claude Desktop on a remote build machine, asks about an open bug, and finds that the server isn't available. He starts rereading the config file for typos.

Desktop can tell him the reason directly. When an MCP server from `claude_desktop_config.json` is missing from an SSH session or doesn't start there, entering `/mcp` in the prompt box opens the **MCP servers** dialog. Devon selects the server in the dialog and reads its status line, which says why.

One status he might find is `Needs a browser sign-in on <host>.` In that case he gets the server's sign-in link from a terminal on the remote machine and opens it in his laptop's browser.